**Messages and tools are not always enough to continue a pause**

A continuation of a `pause_turn` response in the Claude Messages API normally resends the conversation, the paused content and the same `tools`. One more value matters when the turn has files, for example from the code execution tool. So that those files stay with the turn, the new request also passes back an ID from the paused response, following the code execution tool's container reuse. That ID belongs to the response's `container`.